Withdrawing a tool from Claude and explaining why can happen in one message. Under the Messages API beta for mid-conversation tool changes, a developer appends a message with `role: "system"` whose `content` array mixes `text` blocks with the change itself, which holds from that position forward. Such a message is not allowed directly after a paused turn, and the ordinary placement rules for mid-conversation system messages still apply. The blocks that carry the change, with or without accompanying text, are `tool_removal` and `tool_addition`.